# What Claude Reads in a Chat: The Context Window

When you send Claude a message, that message is only one part of what Claude reads. The full body of material is its context window, and much of it consists of standing instructions, meaning guidance that stays in place without being retyped. Your message comes after those standing instructions.

Up to six kinds of material can be in the window: the system prompt, your global instructions, memory notes, files from a folder, the instructions of a skill, and your message. Three of them are present in every chat, and they differ mainly in who writes them.

**The system prompt** is Claude's built-in set of standing instructions. Anthropic is its author. Because it belongs to Claude's context, it travels along with each message you send.

**Global instructions** are standing instructions that you write yourself. Claude has them in every chat, whatever the topic.

**Memory** applies only if it is turned on. In that case Claude takes notes on important things you share, and those notes are included in the context of every chat.

All three occupy room in the context window each time you start a chat. The other two sources of standing context cost less. A skill, which is a set of instructions for one kind of job, uses little room until it is used. Files in a folder also use little room until Claude needs them, with one exception: files in a Claude project do not have that low cost.